If the second of four ordered tool calls in a Claude API response fails, the application may skip calls three and four, provided that it answers each skipped call with a `tool_result` marked `is_error: true` and a brief explanation. Developers can choose this for tools that depend on order, since the API leaves execution order to them in general. There is no choice with the computer use and browser use tools, where it is required and the skip text is defined by each tool. The strategy is sequential execution that stops at the first failure.